A cloud engineer wants to know which AWS resources an agent would define for a serverless project tracker, and how the definition gets checked. Phase 2a of the Canopy build plan, in Anthropic's archived riv2025-long-horizon-coding-agent-demo repository, covers this. It builds one AWS CDK stack, infrastructure defined in code, containing a DynamoDB table with single-table design and GSIs (global secondary indexes), Lambda, an API Gateway HTTP API, an S3 bucket and CloudFront. The stack gets two kinds of CDK tests: snapshot tests and fine-grained assertion tests. Verification runs the tests and then synthesizes the CloudFormation template:

```bash
cd infrastructure && npm test && npx cdk synth
```

The work is committed as "feat: add CDK infrastructure stack". This phase can overlap with Phase 2b, the backend.